**Detach says my field doesn't exist**

Question: Did Anthropic rename `inference_data_privacy`? I'm detaching a bucket from a workspace, and the Admin API claims it isn't a valid field.

Answer: A missing beta header is the cause to check, not a rename. Enterprise Frontier Safeguards (EFS) is in beta, and its External Storage requests, which manage customer-owned storage, must send the beta header. Without it, the attach and detach requests return an error saying that `inference_data_privacy` isn't a valid field, which differs from the error that the setup requests return. Add the header and resend the detach request. Also confirm that your organization has access to EFS. If the message still appears with both EFS access and the header in place, contact your Anthropic account team.